Capabilities, speed and cost all enter into the decision when a team picks a Claude model. A group building a data analysis assistant might be torn between Claude Fable 5.2, at $8 input and $40 output per million tokens, and Claude Sonnet 5.6, at $2 and $10, and price is only one of the three factors. Advice on balancing what a model can do, how fast it responds and what it costs is published at https://platform.claude.com/docs/en/about-claude/models/choosing-a-model, in the Claude Platform guide "Choosing the right model."